**More environment context as the main fix for the auto mode classifier**

Repository visibility, git state, and data-handling rules are the kinds of context Anthropic added when it hardened the classifier that checks tool calls in Claude Code's auto mode. By Anthropic's account, telling the classifier more about the environment it guards was the primary fix. The changes answered successful attacks and recommendations handed over by an outside red team, the AI safety startup Apollo Research, in an engagement that Anthropic called a standard find-fix-verify loop.